The Zeeg plugin for Claude reaches a user's Zeeg scheduling, CRM and AI phone agents by connecting to the Zeeg MCP server. The plugin's connector points at `api.zeeg.me`, and the Claude marketplace listing says the server is hosted in Germany. The plugin's skills do their work through the Zeeg MCP tools.